# How to monitor a dynamic workflow in Claude Code

A dynamic workflow is a JavaScript script, written by Claude, that orchestrates many subagents. Workflows are available on all paid plans (on Pro, enable the Dynamic workflows row in `/config`), with Anthropic API access, and on Amazon Bedrock, Google Cloud's Agent Platform, and Microsoft Foundry. Runs happen in the background, so you can keep using the session while agents work.

**1. Open the run.** Type `/workflows` at any time. It lists running and completed workflows, and selecting one opens its progress view. If the session has only one run, the list is skipped and that run opens directly. To stop a running workflow from the list without opening it, select it and press `x`.

**2. Move around.** The progress view shows each phase with its agent counts, and the footer lists the keys.

- `↑` / `↓` select a phase or agent.
- `Enter` or `→` drills into the phase, then into an agent's detail.
- `Esc` or `←` goes back one level.
- `f` filters the selected phase's agents by status, and pressing it again cycles the filter.

**3. Read an agent.** The detail lists the agent's prompt, its recent tool calls with each call's state (such as still running or failed), and its result. If the agent keeps its own task list, each task appears with its status. Scroll an overflowing detail with `j` / `k`. Press `Enter` to expand it: the prompt and result appear in full, and each call shows its input and the start of its result. `Enter` also collapses it.

**4. Act on the run.** `p` pauses or resumes the run. `x` stops the selected agent, or the whole workflow when focus is on the run. `r` restarts the selected running agent. `s` saves the run's script as a command.